Slint AI Plugins, listed in the Claude marketplace, includes two components. The first is Slint Docs, which connects to docs.slint.dev. The second is named `slint`, written in lowercase, and is described as being for use with `.slint` UI code. Both appear under the "What's included" heading of the plugin's listing, which presents the plugin as a way to enhance Claude's work on Slint GUI applications.